# Pre-rollout checklist: enabling Projects for a Team or Enterprise organization

Projects in Claude Code are in public beta. A project is one ongoing conversation in which Claude starts a thread for each task and tracks the results. Before an Owner turns on **Cloud sessions**, **Chat and Cowork unified**, and **Project coordinator** (in that order), these checks show whether members will be able to use the feature.

**1. Confirm that the organization is eligible.** Some organizations can't have Projects. The excluded ones include organizations with HIPAA enabled, Zero Data Retention, customer-managed encryption keys (CMEK), or certain custom data retention settings. An unsupported retention setting shows up when you turn on **Project coordinator**, as the message "Projects isn't available for organizations with a custom data retention period".

**2. Review seat types (Enterprise).** A **Lite** seat doesn't qualify. Move anyone who needs Projects to another seat type, such as **Standard** or **Chat**, at **Organization settings > Members** (claude.ai/admin-settings/members).

**3. Review custom roles (Enterprise).** Open each role at **Organization settings > Roles**. A member on a custom role needs all six of these permissions:

| Section | Permissions |
| :- | :- |
| Chat | **Chat**, **Code execution and file creation**, **Chat and Cowork unified**, **Projects** |
| Claude Code | **Claude Code**, **Claude Code cloud sessions** |

The Claude Code row also applies to members on a **Standard** or **Chat** seat.

**4. Tell members what happens to existing work.** Classic projects, the kind that members already have in claude.ai chat and Cowork, remain after the rollout. The member who created a classic project can upgrade it from its page. Some can't be upgraded, such as a shared project or an archived one.